**Q: I run a one-person practice. I'm assuming the Litigation Legal plugin for Claude isn't only for corporate legal departments and would fit me too. Correct?**

Correct. The Claude marketplace listing for Litigation Legal says the plugin "adapts to how you work litigation: in-house, firm, or solo." Solo practice is one of the three settings named, alongside in-house work and work at a firm. The distinction shows up in the plugin's setup as well: its cold-start-interview component branches by role, with in-house, firm associate and solo as the options. Practice role is also among the things that the plugin's customize component can adjust later, without repeating the whole interview.